`client.messages.create` is the Anthropic Python SDK method that sends a request to the Claude API's Messages endpoint. The SDK is installed with `pip install anthropic`. A first call passes `model`, `max_tokens` and `messages` as keyword arguments, and each message is a dictionary with a `role` and a `content`. In the quickstart, the code goes in a file named `quickstart.py`, which is executed with `python quickstart.py`.

```python
import anthropic

client = anthropic.Anthropic()

message = client.messages.create(
    model="claude-opus-5-6",
    max_tokens=1000,
    messages=[
        {
            "role": "user",
            "content": "What should I search for to find the latest developments in renewable energy?",
        }
    ],
)
```